**What a paying customer can do about an app's spending**

After agreeing to fund another developer's app from its own Claude organization, a company could still limit the cost or cut the tie. Both actions were available to the customer in the Claude Console: setting a spend cap for that app, and unlinking it. These options came with the beta released on November 17, 2026 for organizations that pay Anthropic directly for API usage, named Linked billing.